# Worked Example: A uv User Prepares for the Sweep

An attendee at Anthropic's Picking the Right Model workshop has no eval and asks Claude Code to follow the τ-bench setup guide from anthropics/cwc-workshops. She prefers `uv`.

Her target is the `airline` domain of tau2-bench. In this open-source Sierra benchmark, an agent converses with a simulated user across several turns, uses tools that look up reservations, change flights and issue refunds, and passes or fails on whether the database ends in the goal state. By the guide's estimate, a 20-task airline slice needs roughly 5-10 minutes per model, which is why it serves well for the sweep exercise.

With the repo cloned, the guide's `uv` route replaces the venv and `pip install -e .` steps with `uv sync`. Everything afterwards stays in `uv`. Any further dependency is added with `uv add <package>`, so it persists in the lockfile and survives `uv sync`. Its import is checked with `uv run python -c "import X"`, and the benchmark is launched with `uv run tau2 ...`.

The API key is handled without ever being displayed. The guide forbids asking her to paste it into chat or using `echo`/`printf` to write it to a file, as either leaks it into the transcript. Claude Code does not ask whether it is exported and instead runs this check:

```bash
python3 -c "import os; print('set' if os.environ.get('ANTHROPIC_API_KEY') else 'missing')"
```

Suppose the output is `missing`. Claude Code then copies `.env.example` to `.env`, tells her to edit that line herself, and makes no offer to read the key from another location. Had the output been `set`, a small Python snippet would have read the variable and replaced the placeholder in `.env` without printing the value.